# The Structure of the commerce-agents Repository

The anthropics/commerce-agents repository on GitHub is the public reference for commerce agents on Claude. It contains two agents, called roles: a shopping agent that a business embeds in its app for customers, and a merchant agent that its staff use to run the back office. Each role runs on three paths, which are the Messages API, the Claude Agent SDK and Managed Agents. Four vertical examples and a Claude Code plugin complete the repository.

The code is organized in layers. What both roles share sits in `commerce-common/commerce_common/`, whose `__init__` lists the modules. The shopping role's core, `shopping-agent/core/shopping_agent/`, holds types, `StorefrontBackend`, config, prompt, `tools/`, gates, enrichment and the executor. The merchant role's core, `merchant-agent/core/merchant_agent/`, has the merchant equivalents and two further modules, `changes.py` and `analysis.py`.

Beside its core, each role has a `skills/` folder of five flows, one `SKILL.md` per flow, and one directory for each path. `runtime-messages-api/` contains `ShoppingAgent`, `MerchantAgent` and the merchant analysis delegate. `runtime-agent-sdk/` expresses each agent as `ClaudeAgentOptions` and includes a console. `managed-agents/` is the manifest directory, with the derived `system.md` and the role's MCP server.

A design rule in the repository's CLAUDE.md ties these layers together: each mechanism is defined once, either in `commerce_common` or in a role core, and all three paths share it. The core also stays domain-neutral. A vertical contributes UI through `PresentationExtension` and keeps everything else to itself.

The plugin, commerce-builder, lives in `plugins/commerce-builder/`. It offers six skills and four commands, and `.claude-plugin/marketplace.json` points at it.